A greeting-card generator has long ended each request with a half-written assistant turn, such as "Dear", so that the model would carry on from that word. After the developer moves to a Claude 4.6 model, those calls fail.

The technique is called prefilling: the last message in the request is an assistant message for the model to continue. Claude 4.6 and later models and Claude Mythos Preview do not support it. They return a 400 `invalid_request_error`:

```json
{
  "type": "error",
  "error": {
    "type": "invalid_request_error",
    "message": "This model does not support assistant message prefill. The conversation must end with a user message."
  }
}
```

The fix is to remove the trailing assistant message so that the conversation ends with a user message. The wish for cards to open with "Dear" can move into system prompt instructions, one of the replacements for prefill on the Claude API.